A saving of 70–80% against traditional per-word translation pricing is the estimate one company gives for a typical store using its service. The comparison rests on a different billing model: merchants pay a flat monthly subscription in place of per-word rates. Both the estimate and the subscription come from Reversia, the Paris-based startup that translates Shopify stores with Claude.